**Cross-language reference: choosing the user profiles namespace**

Code that reads Anthropic's restrictions and bans on a Claude Platform user profile (an end customer's `uprof_` record) needs `enforcement_status` and `enforcement_actions` in the response. Which namespace the SDK or CLI call uses can decide whether they appear, because some releases of the beta namespace add a user profiles beta to the `anthropic-beta` header on their own.

| Language | Call this | Instead of |
| --- | --- | --- |
| Python | `client.user_profiles` | `client.beta.user_profiles` |
| TypeScript | `client.userProfiles` | `client.beta.userProfiles` |
| C#, Go | `client.UserProfiles` | `client.Beta.UserProfiles` |
| Java | `client.userProfiles()` | `client.beta().userProfiles()` |
| PHP | `$client->userProfiles` | `$client->beta->userProfiles` |
| Rust | `client.user_profiles()` | `client.beta().user_profiles()` |
| CLI | `ant user-profiles` | `ant beta:user-profiles` |

With `user-profiles-2026-09-04` or an earlier user profiles beta in the header, both fields are left out and the `enforcement_status[]` list filter fails with a `400`. Where the header is set by hand, delete that beta and preserve any unrelated ones.

Once the fields arrive, the parser in any of these languages needs a default branch, since Anthropic can introduce new values:

| Field holding an unrecognized value | Handle it as |
| --- | --- |
| `enforcement_status` | `restricted` |
| `enforcement_actions[].type` | `restriction` |
| `enforcement_actions[].reason` | `unspecified` |
| `enforcement_actions[].action` | `null` |

For example, a Go service that meets an `enforcement_status` other than `unrestricted`, `restricted`, or `banned` takes the same path as it does for `restricted`.